429 and 529 errors should be retried by clients that use structured outputs or strict tool use with Claude Opus 5.6. The API can return either one when it compiles a JSON output schema. Clients that stream have a second setting to review, the idle timeout. Output arrives in larger pieces, with up to 30 seconds between events, so a short idle timeout needs to be raised.